An engineering rule at a company that builds irrigation planning software says that code written by an agent always executes in a sandbox. A new operator wants to know whether their self-hosted Claude Managed Agents server follows it.

One case does not. With dynamic workflows (beta, on by default), an agent writes a script that starts many agents and combines their results, and that script runs inside the server's own process. No other agent-written code runs there. An interpreter restricts the script, keeping it away from files, the network, other programs, environment variables, credentials and other sessions. The interpreter itself, however, has no sandbox around it.

Keeping dynamic workflows on is appropriate only for an organization that accepts agent-written code running outside a sandbox. This company does not, so it should turn them off: first in each `multiagent_20261001` agent's workflow settings, then with `enabled: false` under `workflows:` in the settings file.